**Q: What happens if the Security Lead puts a multi-line explanation into `summary` or a claim's `evidence` in the Claude Security plugin's `patches.json`?**

The line breaks are folded to spaces. In the Claude Security plugin for Claude Code, `patches.json` is the working record that the Security Lead agent writes for the fix job. Its `title`, `summary` and `tests_run` fields, and each claim's `evidence`, are one-line fields written into the `#` comment header of the patch file. Each attack path's `text` becomes one bullet of a note. An embedded line break in any of these turns into a space. Longer explanation belongs in the note fields, which are markdown body rather than header lines.